A developer of a screenwriting assistant has an old trick for cut-off scenes: take whatever partial text came back, paste it into the conversation, and ask for the rest. After turning on Resumable Messages, the Claude API beta (header `resumption-2026-10-08`) that lets a response pause and be resumed with a token, he plans to do the same with the items in `incomplete_content`.

That step has to go. The `incomplete_content` list, which shows the block that was unfinished at `max_tokens` or the server timeout, is purely informational. Its items must not be sent back in `messages`, and his resume logic can ignore the field altogether. The token for resuming comes from `stop_details.resumption` when its type is `available`.